**A teammate volunteers to connect a customer's bucket**

Ask first which role they hold on Claude Platform, because this job takes an Organization Admin. Next, confirm that the customer was onboarded and that their user profile has Anthropic's approval. Your organization's access needs checking too, including access to customer-managed keys when the customer's key will be registered. Together these are prerequisites for connecting a customer's own bucket to Enterprise Frontier Safeguards (EFS), and access to EFS itself is among the things to check.